A `tool_result` block is how the Ruby Model Context Protocol (MCP) client tutorial reports an MCP tool's output to Claude. Besides its `type`, the block has `tool_use_id`, the `id` of Claude's tool request; `content`, the tool's text output; and `is_error`, which carries the `isError` flag of the MCP result:

```ruby
is_error = result.dig("result", "isError") == true

{ type: "tool_result", tool_use_id: tool_use.id, content: result_text, is_error: is_error }
```